**Q: We only use AI internally and don't build it. Which example situations will the ai-governance-legal interview put to us?**

The cold-start interview in Anthropic's ai-governance-legal plugin (claude-for-legal repository) tailors its scenario prompts to whether a company builds AI or deploys it. For deployers and internal use, there are five:

- An HR team screens resumes with AI before a recruiter looks at them.
- A manager uses AI to summarize performance review notes before writing their own.
- Customer support drafts responses with AI before a human reviews and sends them.
- Finance uses an AI tool to flag anomalies in expense reports.
- Legal uses an AI assistant to first-draft NDAs.

You rate each one as a yes, a conditional yes or a hard no.